**"Not supported" caveats in the React Native share docs**

The React Native share docs for the Zoom Video SDK, as crawled, include explicit "not supported" caveats, according to the troubleshooting notes of the partner-built Zoom plugin for Claude. The caveats apply to some share paths and features, and the notes do not list which ones. The recommended action has two parts: gate share features by runtime capability checks, and provide a fallback UI.